**Allowing a failed content scan in claude.ai**

Allowing is a claude.ai action that applies to a plugin version whose content scan failed. Organization owners can take it, and so can members whose custom role can manage **Libraries**. Afterward, the Plugins API (available to Claude Enterprise organizations) can report the scan in `content_scan` as `completed` with `warn`, along with the `reason` from the failed scan. For as long as the scan is reported that way, the `warn` rules apply: members can be served the version, and a request can make it the served version.